A product manager prototyping in the terminal gets a question from Claude with several choices, and none of them is what she wants. She looks for the row she once used to talk it over, but it is gone.

Claude Code 2.1.339 (December 7, 2026) reworked Claude's questions. It removed option previews and the "Chat about this" row from Claude's questions in the terminal, which explains the missing row.

The same release improved multiple-choice questions in a way that covers her need. She can type on any option to answer in her own words, so she isn't limited to the listed choices. If she starts typing and then decides that the text belongs in an ordinary message, pressing Esc moves what she typed to the prompt.